Documentation of board approval is something a seller of Anthropic stock should be able to provide, and Anthropic warns people to be especially cautious of anyone who cannot produce it for the transfer. A second warning sign is a seller's claim to have structured the transaction to avoid company restrictions. Both matter because Anthropic's bylaws make a sale or transfer void if the Board of Directors has not approved it.